**Custom connector from a Claude plugin's page**

A custom connector is how a user connects when a Claude plugin references an MCP URL that isn't in the Claude directory. The user first adds it from the plugin's page, and afterward it carries a custom label. Team and Enterprise plans split the work: an Owner adds the connector for the organization, and members then connect with their own account.